**I heard Pulpit AI cut its costs by about half after moving to Claude. Is that the right figure?**

The drop was larger than half. Anthropic's Pulpit AI case study reports an 80% reduction in operational costs, with output quality staying high. Michael Whittle, Founder and CEO of the sermon-to-content company, tied the saving to one model: "When we integrated Claude Sonnet into our platform, our costs went down 80% overnight." The case study's headline figure matches his account, listing 80% cost savings overnight when switching to Claude Sonnet.